A human resources coordinator assembled an onboarding deck from several authors, and the slides look unrelated. Her first idea for tying them together is a colored stripe down the edge of each one.

The pptx skill that Anthropic publishes in its anthropics/skills repository shares her goal but rules out that method. It tells Claude to commit to a visual motif, meaning one distinctive element that repeats, and to carry it across every slide. Its examples are rounded image frames and icons in colored circles. It also says, in bold, "Do not use a color bar or accent stripe as your motif".

Following that guidance, the coordinator's deck would drop the stripe and use a single repeated element, such as an icon in a colored circle, from the first slide to the last.